`user.message` is the event type whose content the Claude Managed Agents (beta) server treats as your intent when it evaluates calls under the `auto` permission policy. What you post there can lead the server to allow a call that it would otherwise deny. Untrusted end-user input that you relay through these events counts as intent in the same way. For tools you would not let that end user run without review, configure `always_ask`, which makes each call wait for approval.